**Finding commands and completing file paths in Claude Code**

Forgot a command's name, or want to discover ones you have never used? Claude Code will show its complete list of commands if you enter a single slash, `/`, and wait a moment. A different keystroke pair helps when you want to refer to a file without spelling out its whole path: enter `@`, then press Tab, and the file path is autocompleted for you.